Overnight, a community radio station has Claude Sonnet 5.5 queue the morning playlist in desktop playout software. Now and then the screen grab comes back with nothing, and the volunteer who built the agent wonders whether to send a blank picture or a free-form note.

Neither is the pattern for the computer use tool (`computer_toolset_20260801`), the client toolset whose actions the volunteer's own code performs. The failed `screenshot` call gets a `tool_result` inside a `"role": "user"` message. That block repeats the call's ID as `tool_use_id`, carries `"toolset_name": "computer"`, sets `"is_error": true`, and explains the failure in text:

```json
{
  "role": "user",
  "content": [
    {
      "type": "tool_result",
      "tool_use_id": "toolu_01A09q90qw90lq917835lq9",
      "toolset_name": "computer",
      "content": "Error: Failed to capture screenshot. Display may be locked or unavailable.",
      "is_error": true
    }
  ]
}
```

The `tool_use_id` shown is an example; the real one comes from the `id` of Claude's `tool_use` block.